**Where `environment_variable` credentials work**

`environment_variable` is a vault credential type in Claude Managed Agents (beta). The sandbox sees an opaque placeholder, and the real secret is substituted into outbound requests at egress. That mechanism requires Anthropic-managed egress, so this type is not supported with self-hosted sandboxes. A credential shaped like this one cannot serve a session in a `self_hosted` environment:

```json
{
  "display_name": "Notion API key for sandbox",
  "auth": {
    "type": "environment_variable",
    "secret_name": "NOTION_API_KEY",
    "secret_value": "ntn_your-secret-here",
    "networking": {
      "type": "limited",
      "allowed_hosts": ["api.notion.com"]
    }
  }
}
```